An operations engineer is building a health timeline for agent runs. She cares about errors and state changes, not the conversation, and she has been guessing state from gaps between messages.

The Claude API's Managed Agents sessions (beta) have twelve event types with the `session.` prefix:

- `session.error`, `session.updated`, `session.usage`
- `session.status_running`, `session.status_idle`, `session.status_rescheduled`, `session.status_terminated`
- `session.thread_created`
- `session.thread_status_running`, `session.thread_status_idle`, `session.thread_status_rescheduled`, `session.thread_status_terminated`

The four status names (running, idle, rescheduled, terminated) exist in a `session.status_` form and again in a `session.thread_status_` form. She selects the ones she needs through the `types[]` query parameter of the List Events endpoint:

```
GET /v1/sessions/{session_id}/events?types[]=session.error&types[]=session.status_idle&types[]=session.status_terminated
```

Results are ordered by `processed_at`, chronologically by default, which suits a timeline.